**Questions and answers: finding your way around run1-toml**

run1-toml is the name of an example folder, `examples/run1-toml`, in the Claude Code Migration Kit. Anthropic publishes that kit, a set of prompts, templates and scripts for language migrations with Claude Code, in the repository anthropics/code-migration-kit-with-claude-code.

*Which files make up the parity harness?*
There are two, `py_side.py` and `node_side.mjs`. A parity harness checks whether migrated code matches the original.

*I have the code on my machine. How does the harness find it?*
Set `TOML_SRC` to your Python source checkout, and set `TOML_TS_DIST` to your built TypeScript dist. Those two settings aim the harness at a local clone.

*Can I treat the folder as a demo and run it?*
No. Its README describes the contents as run artifacts preserved from the kit's first dogfood run (the first self-trial of the kit, a migration of toml 0.10.2) and says that they are not runnable demos.

*I want to check what stands behind these artifacts. Where do I look?*
Open `RUN-NOTES.md`, which holds the receipts, the supporting record for the preserved artifacts. It is not inside `examples/run1-toml`. The file lives at the top level of the repository, and from within the folder its relative path is `../../RUN-NOTES.md`.

*Can I open an issue if something does not work?*
The repository is reference code accompanying an Anthropic blog post. It is not actively maintained, and nobody monitors its issues or PRs.